# Interview practice: three questions on MCP toolsets

These questions concern the MCP connector (beta) in the Claude Messages API, where an `mcp_toolset` entry in `tools` configures the tools of one remote Model Context Protocol server.

**1. Beyond `type` and `mcp_server_name`, what can a toolset contain?**

A complete answer lists four optional fields. `default_config` is an object of settings for all tools in the set. `configs` is an object that maps tool names to overrides. `cache_control` is an object that configures a prompt caching breakpoint for the toolset. `tools` is an array holding a pinned copy of the server's tool list, and it requires the `mcp-client-2026-09-15` or `mcp-client-2026-11-21` beta header.

**2. When would you switch off individual tools in `configs`?**

Two situations make this the recommended pattern for write or destructive tools: building a read-only assistant, and wanting a human to confirm before state changes. On a calendar server, that means entries such as `"delete_all_events": {"enabled": false}` and `"share_calendar_publicly": {"enabled": false}`.

**3. Explain what this toolset does.**

```json
{
  "type": "mcp_toolset",
  "mcp_server_name": "google-calendar-mcp",
  "default_config": {"enabled": false, "defer_loading": true},
  "configs": {
    "search_events": {"enabled": true, "defer_loading": false},
    "list_events": {"enabled": true}
  }
}
```

It is an allowlist of two tools with different loading behavior. The `defer_loading` option, used with the tool search tool, keeps a description from being sent to the model initially. `search_events` is on and sets that option to `false` for itself. `list_events` is on and keeps the `true` supplied by `default_config`. All other tools on the server stay off. A common slip is to say that `list_events` gets the system default of `false`, but `default_config` outranks that default.